Kwame is writing onboarding material for new administrators at a public health agency that uses Claude for Government. He had blocked out time for two separate catalogs of settings, one for the people who manage the whole tenant and one for the people who manage a single organization within it, assuming the two screens would have little in common.

One catalog will cover both. In the Claude for Government admin portal, the Config page, where product settings are managed, works the same way at the tenant level and at the organization level, and both levels offer the same list of settings. Kwame's material can describe that list once. For tenant administrators, he should note how to reach each level: **Settings > Config** in the tenant view, or **Switch to org view**, pick the organization, then **Settings > Config**.